Olu is chasing a bug in hand-written code in the anthropic-sdk-typescript repository. To spot one kind of failure he checks whether the error message contains a certain phrase, and to see what is happening he prints the client's configuration, API key included, to the terminal.

Three rules in the repository's CLAUDE.md rule out shipping any of that. Code must never tell failures apart by matching the text of an error, because that text changes without notice; a failure worth handling separately has a type or value to match on instead. Secrets are kept out of errors, logs, and debug output, which covers the key. Library code also never prints to stdout. Where the TypeScript SDK does need to log, the guide directs it through the client's logger, `loggerFor(client)`, and not `console`.